**Q: Is there one last quick pass before an earnings-reviewer report goes to the user?**

There is. The earnings-analysis skill, in the earnings-reviewer plugin of Anthropic's anthropics/financial-services repository, defines a "5-Minute Final Review" to run before sending an earnings update to the user. It has eight items, in this order: Page 1, Numbers, Citations, Estimates, Charts, Length, Hyperlinks and Timeliness. Each item is phrased as one or more short questions about the finished report. According to the skill's best-practices reference, if all items check out, the report is ready for delivery.